**Using tool search here. Is the browser toolset hidden behind it automatically? And can I defer just the rarely used actions?**

Neither. In Claude's browser use tool, `defer_loading` defaults to `false`, so the definition of `browser_toolset_20260801` is not deferred unless you ask for it. Deferral also applies to the toolset as a whole: although the field is written per member inside `configs`, every enabled member has to resolve to the same value, which rules out a mix of deferred and loaded actions. In the stock setup, where `file_upload`, `javascript_exec`, `read_console` and `read_network` stay disabled, deferring the toolset means setting `defer_loading` on each of the other 27 members.